`message.Validate()` is the upfront type check for a response object in the Anthropic C# SDK. It exists because the SDK, by default, throws nothing in the rare case that the Claude API returns a response that doesn't match the expected type. Without the check, `AnthropicInvalidDataException` appears only when code directly accesses the affected property. With it, the response is checked for being completely well-typed right after the call:

```csharp
var message = await client.Messages.Create(parameters);
message.Validate();
```